**Q: I've been reading theory about prompting for weeks. Does Anthropic's AI Fluency course have anything where I actually practice on real work?**

Yes. The Claude Academy course "AI Fluency: Framework Foundations" includes a lesson on the Description-Discernment loop, and it is built around hands-on work. You take the project you planned earlier in the course, in Lesson 5, and carry it out with Claude. Along the way you apply two skills: Description (telling Claude clearly what you need) and Discernment (judging the quality of what comes back).

By the end, you should be able to use both skills on a real project and take part in productive feedback loops between them. The lesson aims for results from human-AI collaboration that exceed what either you or the AI could achieve alone.